PowerPoint (By Anthropic), the extension that lets Claude interact with Microsoft PowerPoint on macOS, includes six tools for slides and their content. The slide and content tools are `add_slide`, `delete_slide`, `get_slide_content`, `set_slide_title`, `add_text_to_slide` and `insert_image`. They account for six of the 11 tools shown in the extension's Claude marketplace listing, and the other five work at the presentation level.